Amara's company uses Claude Code through Amazon Bedrock, and her everyday terminal exports the provider variables for it. She plans to test a plugin from a different, freshly opened shell and wonders whether the tests will reach the same provider.

That depends on the shell. `claude plugin eval`, the command in Claude Code v2.1.269 or later that runs a plugin against test cases, needs the same authentication and model provider as her normal sessions. Each run inherits the provider variables from the shell that launched the suite. She should therefore start it from a shell that exports the same provider variables as her normal sessions, in the plugin root:

```bash
claude plugin eval .
```

The same rule holds for Claude Code on Google Cloud's Agent Platform and on Microsoft Foundry.